**A plugin with hooks sailed through our audit, which checks for `remote` reach and bad scans. What else can we test?**

Declaring a hook makes a version `privileged` when it isn't `remote`, so your rule doesn't catch it. The Claude Enterprise Plugins API supports two optional, stricter tests.

One flags any `reach` other than `contained`. It picks up `privileged`, `null` (unclassified) and any value added later. The other flags a plugin whose `content_scan` or `content_scan.assessment` is `null`, meaning that no completed scan is reported. Where content scanning is off, this second test can flag every plugin.

You can add either test or both. Every test on `reach` reads the stored value, normally worked out under the rules in force when the version was stored, so it can understate an older version's reach.